**Q: I bumped the Anthropic Python SDK and now extra spans are showing up in my tracing backend. I never instrumented those calls. Where are they coming from, and how do I stop them?**

They come from the SDK itself. Version 1.14.0 (2026-10-14) added native OpenTelemetry tracing. If your app registers a global tracer provider, the SDK creates spans with that provider after you upgrade, and they are exported along with the rest of your traces. Requests also get trace context headers from the global propagator.

There are two ways to turn this off. You can pass `open_telemetry=False` to the client, or you can set an environment variable:

```bash
export ANTHROPIC_OPEN_TELEMETRY=false
```